**`patch --type=merge -p '{}'` across the cluster**

This empty merge patch is how step 4 of the self-hosted Claude Managed Agents move on GKE stores each Agent Sandbox object as `v1beta1`. The loop lists four resource types in all namespaces with `-A` and patches each object it finds. Migrate the objects of any other application that uses Agent Sandbox before running it.

```bash
for type in sandboxes.agents.x-k8s.io sandboxclaims.extensions.agents.x-k8s.io \
  sandboxtemplates.extensions.agents.x-k8s.io \
  sandboxwarmpools.extensions.agents.x-k8s.io; do
  kubectl get "$type" -A \
    -o jsonpath='{range .items[*]}{.metadata.namespace} {.metadata.name}{"\n"}{end}' |
    while read -r namespace name; do
      kubectl -n "$namespace" patch "$type" "$name" --type=merge -p '{}'
    done
done
```